Overnight, a code-review bot hits an error saying its thread isn't allowed to use its model. The on-call engineer hopes the test runs it had started are still going, because she has seen them outlive other failures.

In Claude Managed Agents (beta) with async tools, those runs are calls made by the agent's scripts. An `exhausted` error is a `session.error` event whose `retry_status` has the type `exhausted`. Many such errors are stops, after which scripts stay open. One that occurs because the thread isn't allowed to run, or isn't allowed to use its model, is not a stop: the server ends the thread's scripts and closes their calls, writing results with `is_error` set to `true`. She should count those scripts as ended. If the bot uses a self-hosted sandbox, a worker can still run a call that the server closed, so the close doesn't guarantee that a command won't execute.